A head of procurement notices that she pastes the same two things into Claude Cowork at the start of every renewal: the positions her team falls back to when a vendor refuses the first ask, and the company's standard contract terms. With a dozen renewals a year, she sometimes forgets one.

A Cowork project solves the repetition. She creates a project in Claude Cowork from her procurement folder, and her fallback positions and standard contract terms then stay attached for every vendor renewal. For each individual renewal she still gathers the current agreement, the renewal proposal, the usage export and the comparable quotes in one folder, where Cowork compares the contracts and writes the redline table and brief. The project supplies the standing material that does not change from vendor to vendor.